**Claude for Outlook, uploads and Claude Cowork under label blocking**

Claude for Outlook can't check Microsoft Purview sensitivity labels on messages in shared and delegated mailboxes. Files uploaded to Claude aren't checked for labels either, and neither are files read locally in Claude Cowork. Anthropic listed these gaps on November 18, 2026 in its announcement of sensitivity label blocking, an Enterprise public beta that keeps Claude, on a best-effort basis, from reading Microsoft 365 files and email carrying labels the organization picks.